`OrganizationId` and `BucketName` each have a strict rule in the CloudFormation template for Enterprise Frontier Safeguards (EFS) storage. The first must be the Anthropic organization id exactly as you were given it, not your AWS Organizations id. The roles require an external id made from it on every assume-role call, so another value stops Anthropic from using them. The second has to match `^[a-z0-9][a-z0-9-]{1,61}[a-z0-9]$`, which allows lower-case letters, digits and hyphens and excludes dots.